**Content Security Policy for Claude Code artifacts: allowed fonts and scripts**

A Claude Code artifact is a live, interactive web page that Claude Code publishes from a session to a private URL on claude.ai. Each artifact is served under a strict Content Security Policy (CSP) that limits what the page can do. Under that policy, the page can load typefaces from Google Fonts. It can load scripts from six public CDN hosts and no others: cdnjs, Tailwind, jQuery, unpkg, Plotly, and selected paths on jsDelivr, such as `/npm/`.